Aisha is building an HTTP client by hand for a hospital-scheduling startup, and one call fetches the credential store that their agents rely on. She wants to know which Anthropic-specific headers her request builder should accept and what type each one takes.

The Claude API's beta Retrieve a Vault endpoint, `GET /v1/vaults/{vault_id}`, lists three headers, each marked optional:

- `anthropic-version` is a string.
- `anthropic-beta` is an array of AnthropicBeta values.
- `anthropic-workspace-id` is a string.

A vault here is the Claude Managed Agents object that stores credentials for agents during sessions. Although the headers are listed as optional, Anthropic's example requests send `anthropic-version: 2026-10-21` and `anthropic-beta: managed-agents-2026-04-01`, and the Claude Platform on AWS example also sends `anthropic-workspace-id`. Aisha models the beta header as a list and the other two as plain strings.